**Q: I edited a prompt in the Cookbook orchestrator-workers code and now I get "Missing required prompt variable". What's going on?**

Your template contains a placeholder that received no value. In the Claude Cookbook orchestrator-workers recipe (December 19, 2024), prompts are Python templates filled at runtime with variables such as `task` and `context`. The `FlexibleOrchestrator` class fills them with `template.format(**kwargs)`. A missing variable raises a `KeyError`, which the method catches and re-raises as a `ValueError`:

```python
def _format_prompt(self, template: str, **kwargs) -> str:
    """Format a prompt template with variables."""
    try:
        return template.format(**kwargs)
    except KeyError as e:
        raise ValueError(f"Missing required prompt variable: {e}") from e
```

The message ends with the missing name. Supply it as a key in the `context` dictionary given to `process()`, or remove the placeholder.